No single check catches every broken tool input in a streamed Python request to the Claude API. A `try` around the stream catches the `ValueError` raised for wholly unparseable JSON. Looking for a `max_tokens` stop reason catches arguments that were cut off at the token limit yet still parsed into a partial object. Validating `block.input` is the sole way to notice malformed JSON that quietly became a shortened or mistyped object. All three are needed once a tool uses `eager_input_streaming`, because the server then stops validating its input.